**Q: The dashboard my analytics connector shows in Claude feels cramped. If I enlarge it, do I lose the ability to chat?**

No, you keep it. An interactive connector displays an app from a connected service inside your Claude conversation, and some of those apps have a full-screen button. If yours does, use it to give a dashboard or a document more room. The message box remains on screen in that view, so you can go on asking Claude questions while you work in the app.

Whether the button exists depends on the connector. Each developer builds their own app, so what you see varies, and the full-screen option is available only when the app includes it.